**Worked example: from the right to withdraw to the dropout analysis**

Suppose a researcher drafts a two-arm randomized trial with clinical-trial-protocol, a skill in Anthropic's anthropics/healthcare repository. Withdrawal appears both in consent and in statistics.

**At enrollment.** Following the skill, the principal investigator or a qualified, trained designee obtains consent before any study-specific procedure. The candidate hears a verbal explanation and receives a written informed consent form (ICF) in their native language, at an 8th grade reading level and free of jargon. They get at least 24 hours to review it if possible, and their questions are answered. The process stresses that participation is voluntary and that they may withdraw.

**In the form.** Voluntary participation and withdrawal rights are two of the key elements that the skill lists under 21 CFR 50.25. The others are research purpose, duration, procedures, experimental nature, risks/discomforts, benefits, alternatives, confidentiality, compensation (if applicable) and contact information.

**At analysis.** Some participants leave, more from one arm than the other. The statistical plan compares time to discontinuation with Kaplan-Meier and log-rank methods and tabulates the reasons for leaving. It then assesses whether the differential dropout suggests informative missingness. Where covariates are missing, the plan uses complete-case analysis if the gaps are few and multiple imputation otherwise.

**In the report.** The write-up describes the patterns of missingness, states n (%) missing, breaks down reasons by arm, and gives the sensitivity results and their impact on conclusions.